**Charts in artifacts without loosening a setting**

A project manager wants Claude to draw flow diagrams and bar charts for her status reports. Her administrator had turned off nonessential services on their third-party (3P) deployment of Claude Desktop, which once broke those visuals, so she has been redrawing them in a slide tool.

An update removes the need for that workaround. Claude Desktop v2.37337.1 (2026-10-13) changed `disableNonessentialServices` so that it no longer turned off Chart.js, Grid.js, and Mermaid in artifacts. Those three libraries, used for charts, tables, and diagrams, began to come with the app.

The administrator can leave `disableNonessentialServices` as it is. Once her computer runs v2.37337.1 or later, she can ask for an artifact that uses Chart.js, Grid.js, or Mermaid.